**I assumed the `/buyer-list` command in the Investment Banking plugin spells out the whole buyer-screening method itself. Is that right?**

No. The `/buyer-list` command file in the Investment Banking plugin, part of Anthropic's anthropics/financial-services repository on GitHub, is short and hands the work to a skill. Its core instruction to Claude reads:

```
Load the `buyer-list` skill and build a universe of potential strategic and financial acquirers.
```

So the command and the skill are two separate pieces that share a name. The command is what a user types; it tells Claude to load the `buyer-list` skill and use it to assemble the universe of potential acquirers, both strategic and financial. The plugin's README lists the `buyer-list` skill among its Deal Materials skills.